**Formatting rules for the final Word report in the initiating-coverage skill?**

Task 5 of the initiating-coverage skill, in Anthropic's anthropics/financial-services repository, sets these requirements for the finished equity research report. Fonts must be professional, meaning Calibri, Arial or similar. Headers and footers are required, with page numbers, and section breaks separate the major sections. Charts and tables are placed inline with the text. Markdown syntax such as #, ## or ** must not be visible in the document. That check is relevant to the Task 1 research and Task 3 valuation text, which Claude reads from .md files.